New content goes at the end of a Claude Opus 5.6 conversation, and older content is left alone. The reason lies in how thinking blocks are handled: once the model has produced one, the block is tied to the system prompt, tool definitions and messages that came before it. On resending the block, the Claude API verifies that `system` (`system_` in Ruby, `System` in C# and Go), `tools` (`Tools` in C# and Go) and those prior messages are unchanged. That verification is called the prefix check.